**Breaking down usage and cost by Project or Project tag**

A developer who wants Claude usage or cost figures split per claude.ai Project, or narrowed to Projects carrying a given tag, needs an Anthropic TypeScript SDK release whose reports accept those dimensions. That support arrived on 2026-12-10, together with Project tags in the Admin API and a new `delivery_health.traces` field for telemetry destinations in beta. The release that delivered all of this was 1.20.0.